Customers of a custom bedtime-story service wait in silence while a helper agent drafts chapter two, then get the whole chapter at once. The developer wants the words to appear as they are written.

Live previews in Claude Managed Agents (beta) fit. Each subagent in a multiagent session runs in its own thread, and every thread's stream accepts the same `event_deltas[]` parameter as the session-level stream. Opt in on the drafting helper's thread, with the brackets URL-encoded:

```
GET /v1/sessions/{sid}/threads/{tid}/stream?event_deltas%5B%5D=agent.message
```

Here `{sid}` is the session id and `{tid}` is the helper's thread id, which `session.thread_created` supplies as `session_thread_id`.

Only plain assistant text is previewed. The helper's reply to its coordinator travels as `agent.thread_message_sent` and never produces deltas, so its prompt must have it write the chapter as an ordinary message in its own thread before reporting back.